A platform engineer's dashboard charts skill changes across his company, yet one frequently edited skill never shows any. He has watched its owner save new versions all week.

If that skill works as a plugin, the Claude API's compliance activity feed (`GET /v1/compliance/activities`) logs its changes under plugin activity types rather than skill types. Three substitutions apply:

- `claude_plugin_version_created` replaces `claude_skill_version_created`.
- `claude_plugin_served_version_updated` replaces `claude_skill_served_version_updated`, which covers changes to the version members get.
- `claude_plugin_security_scan_override_updated` replaces `claude_skill_security_scan_override_updated`, which covers allowing a version despite its security scan's verdict or revoking that allowance.

The fix is to include both types of each pair in the filter:

```
GET /v1/compliance/activities?activity_types[]=claude_skill_version_created&activity_types[]=claude_plugin_version_created
```

The `activity_types[]` parameter cannot be combined with `exclude_activity_types[]`.